`LiveTranscription` is a TypeScript React component in the live transcription example of the Zoom plugin's video-sdk skill. The Zoom plugin is partner-built and lives in the anthropics/knowledge-work-plugins repository on GitHub. The component targets the Zoom Video SDK for Web, pulls `VideoClient` and `LiveTranscriptionLanguage` from `@zoom/videosdk`, and accepts two props: `client`, typed as `typeof VideoClient`, and a boolean `isHost`.

```typescript
import { VideoClient, LiveTranscriptionLanguage } from '@zoom/videosdk';

interface TranscriptionProps {
  client: typeof VideoClient;
  isHost: boolean;
}
```